The beta header is one of the things the Admin API requires on requests that set up External Storage, the API's name for customer-owned storage in Enterprise Frontier Safeguards (EFS), a beta feature. A setup request sent without it returns an error. Two other causes also produce errors on these requests: the organization hasn't been given EFS access yet, or the caller authenticates with an access token that lacks the `org:admin` scope. The scope condition applies when an access token is the credential in use.